**Surely a static API key is the only way to authenticate a backend service to the Claude API? We already run Okta and Entra ID.**

That stopped being true on May 4, 2026, when Anthropic launched Workload Identity Federation. It lets a workload authenticate to the Claude API with short-lived OIDC tokens issued by your own identity provider, instead of a long-lived static API key.

Okta and Microsoft Entra ID were both among the named providers, along with AWS IAM, Google Cloud, GitHub Actions, Kubernetes, SPIFFE, and more. Setup takes place in the Claude Console, where you configure issuers and federation rules. You don't write the token plumbing yourself, because the SDK handles token exchange and refresh automatically.